A catering company's Ruby app has a constants file with a model name, a long block of instructions and a tool list. Each feature that plans menus copies those three values into its own code. The developer wants them to live in one place.

In Claude Managed Agents, that place is the agent object. An agent is a reusable, versioned resource that holds the model, the system prompt and the tools, which the Ruby SDK spells `model`, `system_` and `tools`.

```ruby
agent = client.beta.agents.create(
  name: "Menu Planner",
  model: :"claude-opus-5-6",
  system_: "You plan catering menus.",
  tools: [{
    type: "agent_toolset_20260401",
    default_config: {permission_policy: {type: "auto"}},
    configs: [
      {name: "web_fetch", enabled: false},
      {name: "web_search", enabled: false}
    ]
  }]
)
```

Each feature then passes the stored agent ID to `client.beta.sessions.create`. A session that needs other values can override them for itself alone with the `agent_with_overrides` form of `agent`.